**Q: Can my Claude Code plugin ship a CLI tool that Claude calls by name, with no full path? Any catch?**

Yes. Place the executable in the `bin/` directory at the plugin root. While the plugin is enabled, files there are on the Bash tool's `PATH`, so Claude runs them as bare commands. A file at `bin/deploy-tool` is invoked simply as `deploy-tool`.

The catch is distribution. claude.ai and Cowork don't install a plugin that has a `bin/` directory, and that includes a plugin you distribute through claude.ai organization settings. If the plugin has to be installable on claude.ai or Cowork, it can't contain `bin/`.